**I downloaded an object from our Sealed Safety Data bucket with admin credentials and can't make sense of it. What do I need to open it?**

Your team can't read it, and admin rights on the bucket don't change that. Under Enterprise Frontier Safeguards (EFS, in beta), Sealed Safety Data consists of prompts, responses, and model reasoning encrypted in Anthropic's format. It exists for automated safety monitoring, and it remains closed to your team even though it sits in storage that you own.

To see what was sent to Claude and what came back, use Transcripts. A Transcript is a readable copy of a prompt and response, written for your team. Transcripts go to the bucket selected under the workspace's **Safety Case and Transcript storage** setting, along with Safety Cases.